**Q: Honestly, fair use on this one could go either way. I assume the ip-legal takedown skill still writes the notice and tacks on a caveat?**

It does not. The skill, in Anthropic's claude-for-legal repository, asks you to rate fair use as unlikely, debatable or likely, and it records the answer in the notice file. On "debatable" or "likely," it tells Claude not to draft and to route the matter to attorney review with this message: "Fair use is debatable/likely on these facts. Sending a takedown on a use that is protected by fair use is the exact §512(f) exposure the statute creates. Route this to counsel before any notice goes out."